Existing vectors from a Voyage AI model with multiple output dimensions, such as `voyage-code-4`, can be made smaller locally: slice off everything after the first dimensions, then divide each row by its Euclidean norm to restore length 1. A zero norm should raise an error so that no division by zero occurs. This is truncation of Matryoshka embeddings, which hold coarse-to-fine representations in one vector. In Python with `voyageai` and NumPy:

```python
import numpy as np
import voyageai


def embd_normalize(v: np.ndarray) -> np.ndarray:
    row_norms = np.linalg.norm(v, axis=1, keepdims=True)
    if np.any(row_norms == 0):
        raise ValueError("Cannot normalize rows with a norm of zero.")
    return v / row_norms


vo = voyageai.Client()
embd = vo.embed(["Sample text 1", "Sample text 2"], model="voyage-code-4").embeddings
resized_embd = embd_normalize(np.array(embd)[:, :256]).tolist()
```